**Q: I'd like a scheduled task in Claude Code Desktop to rewrite its own prompt or reschedule itself, fully hands-off, every night. Will that work?**

Self-updating is possible, but not hands-off. A Claude Code Desktop scheduled task can change its own schedule or its own prompt by calling an MCP (Model Context Protocol) tool named `update_scheduled_task`. The condition is that you take part every time: click **Run now** on the task's detail page and approve the call. A single approval doesn't cover later updates, since each one needs the same steps. So plan on being at your computer whenever you want the task to modify itself.